**Q: I have a session export zip from my old work laptop. Can I load it into Claude Desktop on any other machine?**

Only under certain conditions. In Claude Desktop on 3P, the version of the setup that uses a third-party inference provider, session export saves your Claude Desktop data to an unencrypted zip file. The import wizard on another device can import that file if:

- the device has the same operating system,
- it belongs to the same organization, and
- both devices run Claude Desktop 4.23118.0 or later.

An export from macOS therefore won't import on Windows. It also won't work if your admin has limited import to specific organizations, because that setting turns off import from a file.